`curl https://<proxy>:8080` isn't a valid health check for an MCP tunnel on Claude Platform (research preview). The command fails with `wrong version number`, and that outcome is expected: the proxy's listener speaks plaintext WebSocket, and TLS occurs inside the WS stream. To verify the tunnel, send a request through a Managed Agent or through the Messages API.